**License and README requirements of Anthropic's plugin directory**

Anthropic's directory requires two things of a Claude plugin besides its manifest: a license and a README of at least 40 words. The license can take either of two forms, a `LICENSE` file in the plugin folder or the `license` field in `plugin.json`:

```json
"license": "MIT"
```

When you submit the plugin, the developer portal validates its manifest, README, license, and scripts.